Infobip Message provides two tools in the Claude Marketplace, named `check_status` and `send`. The listing that names them describes Infobip Message as a way to send SMS, RCS, MMS, and Viber messages through Infobip in Claude. It also states that an AI agent can send across those channels through a single tool call, with the possibility of getting delivery reports back.